**Field guide: Zoom Windows Meeting SDK feature errors, sorted by what they describe**

Many global `SDKERR_*` codes in the Zoom Windows Meeting SDK name the thing that blocks a feature. This guide groups them by subject, using the descriptions in the partner-built Zoom plugin's checklist for SDK v6.7.2.26830 (`anthropics/knowledge-work-plugins`).

**The computer.** An operating system that doesn't support a setting gives 25, `SDKERR_SETTING_OS_DONT_SUPPORT`. A machine under the minimum requirements for virtual background gives 27, `SDKERR_HARDWARE_NOT_MEET_FOR_VB`. Absent devices give 16, `SDKERR_NO_AUDIODEVICE_ISFOUND`, for audio and 17, `SDKERR_NO_VIDEODEVICE_ISFOUND`, for video.

**A component.** The transcoder module cannot be found under 10, `SDKERR_TRANSCODER_NOFOUND`, and the video service is not ready under 11, `SDKERR_VIDEO_NOTREADY`.

**The meeting.** Code 20, `SDKERR_MEETING_DONT_SUPPORT_FEATURE`, means the current meeting does not support what was requested. Annotation is disabled under 24, `SDKERR_MEETING_ANNOTATION_IS_OFF`. No recording is in progress under 9, `SDKERR_NORECORDINGINPROCESS`. There is no sharing under 22, `SDKERR_MEETING_YOU_HAVE_NO_SHARE`, and no raw sharing data under 29, `SDKERR_NO_SHARE_DATA`.

**The user.** Someone who is not the presenter meets 21, `SDKERR_MEETING_NOT_SHARE_SENDER`. A new privilege that cannot be assigned returns 19, `SDKERR_FAIL_ASSIGN_USER_PRIVILEGE`. A recording disclaimer that needs processing returns 28, `SDKERR_NEED_USER_CONFIRM_RECORD_DISCLAIMER`, and disabled email login returns 26, `SDKERR_EMAIL_LOGIN_IS_DISABLED`.

**The request itself.** Wrong `ViewType` parameters lead to 23, `SDKERR_MEETING_VIEWTYPE_PARAMETER_IS_WRONG`. An attempt to subscribe to one's own stream leads to 30, `SDKERR_SHARE_CANNOT_SUBSCRIBE_MYSELF`.